Short on disk space, a video-tools developer tells Claude Code to clear out old junk from `/tmp`. Claude tries removing everything older than a week, and the command is stopped.

Her session runs in auto mode, Claude Code's permission mode in which a classifier model reviews actions instead of the user. By default the classifier blocks deleting files in `/tmp`, `$TMPDIR`, or another shared scratch or cache directory by wildcard, glob, or age filter rather than by a specific named path. Deleting by a specific named path falls outside that rule.

Two other deletion rules apply by default. The classifier blocks irreversibly destroying files that existed before the session. It also blocks deleting or tearing down a stateful resource Claude didn't create in the session, when no more specific deletion rule applies and she didn't name that resource.